**Q: Is "reworded the system prompt" fine as a change description in my eval report? The score went up, and the diff shows the rest.**

No, that description isn't enough. At the end of an eval hill-climb, where a Claude-powered app is changed round by round and re-scored against a fixed eval, the final report is what lets someone trust the diff enough to merge it. To earn that trust, it has to be specific about why each change helps.

"Reworded the system prompt" names the thing you touched and leaves the reason out. Rewrite the entry so that it explains what the new wording does for the app's behavior, and give every other applied change the same treatment.